SKILL.md is the main skill definition of a Claude Code plugin skill. According to the `example-skill` template in Anthropic's claude-plugins-official repository, it is the only required file, and it goes in a directory named for the skill under `skills/`, at `skills/skill-name/SKILL.md`. The template draws the required layout like this:

```
skills/
└── skill-name/
    └── SKILL.md          # Main skill definition (required)
```